A test of whether a skill gets invoked should reflect what the user will really see. To achieve that, Anthropic's skill-creator skill, in the claude-plugins-official repository on GitHub, has Claude test descriptions against the same model that is running the present session. Claude finds the model ID in its system prompt and supplies it as `--model <model-id-powering-this-session>` when it starts the description optimization script with `python -m scripts.run_loop`.